A ski-resort booking site runs its trip-suggestion agents on self-hosted Claude Managed Agents twice: on Docker Compose for testing and on Kubernetes for production. Both use `inference.provider: foundry`, and the developer put the Microsoft Foundry key in `ANTHROPIC_API_KEY` out of habit.

The server ignores that variable under `foundry`. A Foundry API key belongs in `ANTHROPIC_FOUNDRY_API_KEY`, and how it reaches the server depends on the install:

* **Compose stack:** Pass the variable to the server. If that changes `.env` or `docker-compose.yml`, run `docker compose up -d`, since a restart doesn't reread those files.
* **Kubernetes:** Put it in the `cma-server-upstream` Secret.

One detail can affect the production cluster. If the server values file has `earlierNames: true`, the Secret has another name, so the developer checks that setting and looks up the earlier name before storing the key.